**Q: I'm fairly new to Claude Code and I was working in a cloud session when it said "Authentication error". I figured my login was broken, so do I need to sign in all over again?**

Not for this particular message. If the full text in your Claude Code cloud session reads `Authentication error · This may be a temporary network issue`, the fix is to send your message again. The wording itself points to a network problem that may pass. Check the exact text first, though: other Claude Code authentication messages, such as `Login expired · Please run /login`, do ask you to sign in again.